**If Get chat messages omits a cloud session's scratch files and network traffic, surely some other Compliance API endpoint has them?**

No endpoint does. When a Claude Enterprise chat continues in a session in the cloud, some files never leave that session, for example the intermediate files a script writes on the way to its final output. Because Claude does not give them to the user, they appear in neither the `files` array nor the `generated_files` array of any message, and nothing in the Compliance API downloads them.

Network connections have the same limit: no endpoint lists the connections the session attempts. What you can see of network activity is whatever shows in the tool calls and tool results that the endpoints return, such as the `tool_use` and `tool_result` blocks in a message's `content`.